`scvi.model.SCANVI.setup_anndata` registers an AnnData object for the scANVI model in scvi-tools. Besides `layer` for the raw counts and `batch_key` for the batch column, it takes `labels_key`, which names the column holding cell type labels. The data preparation reference in the scvi-tools skill of Anthropic's Bio-Research plugin gives this call:

```python
scvi.model.SCANVI.setup_anndata(
    adata,
    layer="counts",
    batch_key="batch",
    labels_key="cell_type"
)
```